**Internal request: cloud prerequisites for risk detection**

*To: cloud infrastructure team. From: agent platform team.*

We are bringing up two self-hosted Claude Managed Agents servers and want risk detection, which reviews agent sessions and flags risky ones, working on both. Each uses a supported inference provider, and each provider has a prerequisite.

**Server 1: Claude Models on Google Cloud (Google managed).** Please update this organization policy:

```text
Policy: constraints/vertexai.allowedPartnerModelFeatures
Allow:  publishers/anthropic/models/claude-haiku-5-5:structured_outputs
```

**Server 2: Microsoft Foundry.** Please send us the deployment's name. If it differs from the model ID, we need to map the model ID. If the two match, no mapping is needed.

**Please confirm for both servers** that none of the following is planned, since risk detection isn't available with any of them:

1. Our own authorization service.
2. A setup for several tenants.
3. A setup that rejects calls with no workspace.

Also tell us if `inference.provider` will be `gateway` on either server. In that case the **Risk detection** page would appear while every check failed immediately.

**What we'll handle.** We intend to leave `risk_detection.serve` (`CMA_RISK_DETECTION__SERVE`) unset, so each server offers the feature if it can run it. We can set `false` to turn it off. We are avoiding an explicit `serve: true` for now, because with it a server doesn't start if it is set up for several tenants, if `retention_age` is under `672h`, or if a `mail` section sets only one of `mail.username` and the password.